**Q: Zoom support asked for my "Web Tracking ID". I assumed it gets printed in the browser console, so I've been scrolling through that. Am I looking in the right place?**

No, look in the **Network** tab of the browser DevTools. According to the SDK logs reference in the Zoom plugin for Claude (Anthropic's knowledge-work-plugins repository), the Web Tracking ID is the value of the `x-zm-trackingid` response header. The request that carries it differs by product:

- Meeting SDK Web: the request starting with `info?meetingNumber...`
- Video SDK Web: the request starting with `lsdk?topic...`

Click the request, open its Response Headers and copy the value, which looks like this:

```
x-zm-trackingid: v=2.0;clid=us04;rid=WEB_abc123xyz...
```

The reference calls this ID essential for Zoom support to investigate Web SDK issues, since it helps them trace your session.